Two developers on a TypeScript tutoring app disagree about design. One wants their own application to react when Claude declines a student's request. The other would prefer to have this handled on the server side. Neither has seen real code for either option.

The refusal-fallback examples in Anthropic's SDK repositories show both approaches to falling back after a refusal. The client-side approach registers middleware. The server-side approach uses the `fallbacks` parameter. The examples also cover fallback state.

For this app, the programs are under `examples/` in `https://github.com/anthropics/anthropic-sdk-typescript`. They are runnable and use exact TypeScript syntax, so the pair can read the middleware registration and the `fallbacks` parameter side by side before choosing. The Python, Java, Go, Ruby, C# and PHP repositories carry these examples too; the Rust repository does not.